**Q: New here! My app uses Claude Sonnet 4.6 with thinking turned on. When a person types a follow-up, does the cached conversation survive?**

Yes. On Claude Sonnet 4.6, thinking blocks from previous turns are preserved by default. Sending a regular user message, meaning one that isn't a tool result, leaves the Claude API messages cache valid.

The same default applies to Sonnet models after 4.6, Opus 4.5 and later (Claude Opus 5.6 included), Claude Haiku 5.5, Claude Fable 5, Fable 5.1 and Fable 5.2, Claude Mythos 5, Mythos 5.1 and Mythos 5.2, and Mythos Preview.

Earlier Opus and Sonnet models, and Haiku through 4.5, strip those blocks and lose cache. Separately, keep thinking enabled consistently, since toggling it between requests invalidates the messages cache on every model.